**Design note: what counts as one change in an eval hill-climb**

Hill-climbing improves a Claude-powered app by applying a change each round, rerunning a fixed eval, and keeping or reverting the change. The unit of change is defined by its hypothesis and judged by its effect.

*Effect, not length.* The number of lines in a diff says nothing about whether the eval will detect it. A single missing fact can be the entire fix, and so can a new tool or a different `effort` setting.

*Root over surface.* The eval has a noise floor, the chance variation in its scores, and a change has to exceed it to be visible. Rewording a line is the weak option. The stronger move is to rewrite the part of the prompt that produces the bad behavior, or to add the rule or capability whose absence produces it.

*One hypothesis per patch.* A root fix may edit five places and still be one change, provided all five follow from one explanation of why cases fail. The patch is kept whole or reverted whole. Bundling unrelated fixes is reserved for a breadth pass, used when several gaps are each too small to measure on their own.

*More than one lever.* The artifact's wording is not the only thing that can move. An early round spent on a tool description or an API parameter can be worthwhile because it explores where the headroom is.

*Removals need a forecast.* Deleting a prompt block is also a change, and transcripts understate its risk. They record visible actions that the block causes, while whatever it prevents or silently enables leaves no trace. A removal proposal therefore states which cases should regress alongside those that should recover.